`source.file` gives a Claude Code mod's `Image` element its picture as a file path. In iTerm2, in tmux, and in the Desktop app, an `Image` with a path in `source.file` doesn't draw the picture and shows only its `alt` text. The alternatives are `source.png` and `source.rgba`, which carry the picture itself as base64 and let it show in those three places.